**Why `origin/main` is missing on the runner**

Sam writes a helper that compares Claude's commits with `origin/main`. It works on his laptop, but in sessions on his company's own servers the ref isn't there.

Those sessions run in a Claude Code self-hosted environment, in public beta on Team and Enterprise plans, where a runner process prepares the repository and starts Claude Code. By default the runner checks out with init+fetch, so only `FETCH_HEAD` exists. The `origin/*` refs that Sam expects exist in clone-based checkouts.

After checkout, the runner creates the session's outcome branch, and the session starts on it. A custom setup that skips this branch creation can leave a detached HEAD.

Sam's helper should accept `FETCH_HEAD` as a baseline, as the reference Stop hook script for self-hosted runners does:

```sh
d="$CLAUDE_PROJECT_DIR"
base=""
git -C "$d" rev-parse --verify -q FETCH_HEAD >/dev/null && base="FETCH_HEAD"
```